An architect has spent years clipping site notes, product documents and reference files into Evernote. Starting a new renovation, he wonders whether an AI tool can use that archive without his rebuilding it somewhere else, and whether the results can end up back beside the rest.

According to its Claude marketplace listing, the Evernote MCP server does both. The server is the piece that connects an Evernote account to a person's AI tools, "so they can work from the notes, documents, and files you've already collected." The listing names three kinds of work. The server can search across years of captured material, it can edit and organize what is there, and it can file new work straight back into notebooks. For the architect, old project notes become the starting material, and a new summary can be saved into the renovation's notebook.